A gateway, authorization server, Google Cloud provider, or AWS has four questions to settle about an incoming token from Claude. Whether Anthropic issued it is answered by the issuer together with the signature, verified against Anthropic's published public keys. Whether it was meant for this destination is answered by the audience, and whether it's fresh by the expiry. Which organization it belongs to comes from the subject. Those five checks apply to every identity token in Claude Tag's Federated agent access.